**If I set `earlierNames: false`, can I leave out the gateway Service names?**

*We first installed self-hosted Claude Managed Agents at 0.14.0 on Kubernetes. Our sandboxes use the egress gateway. I assumed the explicit Service names matter only to people who keep the old `cma-onprem` naming.*

They matter either way. On a deployment first installed at 0.15.0 or earlier, each sandbox values file that sets `egress.mode: gateway` must name the server's two Services, or `helm upgrade` fails. The `earlierNames` setting in the server values file decides only which names you write. With `earlierNames: false`, add:

```yaml
egress:
  gateway:
    serverService: cma-server
    serverEgressService: cma-server-egress
```

With `earlierNames: true`, the values are `cma-onprem` and `cma-onprem-egress`. Check every sandbox values file that uses gateway mode.